Henrik has a board call in twenty minutes. Earlier he asked Claude in the finance Slack channel to assemble a list of overdue invoices, and now he wants to know how far along it is. His instinct is to post a fresh message in the channel asking for status.

The better place is the thread where the task is already running. Claude Tag, which is Claude working inside a team's Slack channels, runs longer tasks in a working session bound to one thread, and Claude reads new replies there as it works.

To check in, Henrik opens the thread under his original request and replies in plain words:

```
how's it going?
```

That question is enough. He does not have to wait for the task to finish before speaking up, because a running session takes in replies in its thread during the work.